A site reliability engineer notices that tool calls from one partner's aging MCP client still succeed, yet the proxy never applies its per-region routing rule to them.

SEP-2243, an MCP proposal for the Streamable HTTP transport (created 2026-02-04, now Final), describes this behavior. Servers can mark a tool parameter with `x-mcp-header` in its JSON Schema so that its value is mirrored into an `Mcp-Param-{Name}` header that intermediaries can read. Older clients that do not support `x-mcp-header` still function, but they do not provide the header-based routing benefits that servers may depend on.

To get the routing, the partner needs a client that implements the MCP version containing this specification, since such clients MUST support the extension. The SEP records the accepted design only, and the current MCP specification is the authority on present requirements.